Sound numbers and a usable file are different requirements, and an agent's DCF model may need to meet both. "COGS and operating expenses are modeled separately" and "Terminal growth rate does not exceed long-term GDP growth" test the analysis, while "All figures are in a single .xlsx file with clearly labeled sheets" tests the delivery format. In Claude Managed Agents (beta), criteria of both kinds can sit together in one document, the rubric that scores an outcome (the session's defined end result).